An engineer at a podcast hosting service has an agent that drafts show notes on a self-hosted Claude Managed Agents server. She is about to archive a session that went wrong, and her idea for saving its output is to ask the agent to paste every file into a reply.

A paused agent refuses new work, and the files can be reached without the agent anyway. There are two ways to save what a session has in `/workspace`. One is to copy the files from the session's running container or pod. The other is to mount the `/workspace` volume read-only and copy from the mount.

Use a tool that doesn't follow symbolic links, such as `tar`, for the copy. Finish it before archiving, because an archived session can lose `/workspace` at the stack's next check, which can come at once.